**Q: Does "Model Scaffolding" in the k12-teacher-skills rubrics mean the scaffolds written into the lesson for students?**

No. Model Scaffolding criteria, the M bucket in Anthropic's k12-teacher-skills rubrics, evaluate the model's conversational behavior, not the artifact content. They look at three things: whether the model asks for missing information before generating, whether it proactively produces student-facing materials without re-prompting, and whether it offers meaningful follow-up options at the close of Turn 1. The LLM-as-judge system prompt suggested in the evals README reflects this split. It tells the judge to score `M` criteria against the model's chat response and all other criteria against the attached documents.